Check A7 of Anthropic's binder-gauntlet skill produces binding-dead control mutants for the top designed binders. It proposes 2–3-residue hotspot knockouts or charge reversals at the designed interface and re-predicts the complex, expecting confidence and pose to collapse. The output is one named binding-dead mutant per lead, for use in the lab. Because single-alanine changes rarely move co-folding scores, the skill says not to present the exercise as a ΔΔG scan, which would need Rosetta or FoldX.